To track sign-offs on purchased art assets, a game studio's developer gave Claude a `log_approval` tool that writes to an approvals table. The purchase function consults that table, which looks like a solid gate.

It isn't one, because the table holds whatever Claude sends. The studio uses async tools on the Claude Messages API: the approval request gets a `tool_result` with `status: "running"`, and the answer comes later. During that time, text in another tool's output, such as a vendor's email, can look like the awaited result, and Claude sometimes treats it as real. Records that gate a risky call should be filled from the approver or the checking system itself. Anything that Claude sends is not a valid source, and neither is text that a tool passes on. The fix is to remove `log_approval` and have the producer's approval screen write the row directly.